**Anthropic's general retention rule for Claude consumer products**

Anthropic's Privacy Policy sets the basis for how long personal data from Claude's consumer products is kept. For products such as Claude Free, Pro and Max, and for Claude Code used from accounts on those plans, Anthropic retains personal data for as long as reasonably necessary for the purposes and criteria that the Privacy Policy outlines. Commercial products such as Claude for Work and the Anthropic API have their own retention article, so customers of those products should consult that article instead.